Yuki, a game developer, watches Claude Code begin yet another turn on a save-file migration she thought was finished. She wants to know why the work keeps being judged incomplete.

She set a completion condition with `/goal`, so an evaluator, a separate model from the one doing the work, checks that condition after each turn. While the goal is active, the transcript shows each verdict the evaluator returns. Pressing Ctrl+O shows the reason behind a verdict.

The status view gives a second route. Running the command with no arguments displays, among other details, the most recent reason:

```text
/goal
```

That reason lets Yuki see what Claude is working toward next. It appears in the status once the first evaluation has run.